`get_latent_representation()` returns the integrated representation from a trained scVI model. The scvi-tools integration reference in Anthropic's bio-research plugin stores it under `adata.obsm["X_scVI"]` and uses it for clustering and visualization with scanpy (`sc`). It computes neighbors with `n_neighbors=15`, builds a UMAP, runs Leiden clustering at resolution 1.0, and colors the plot by batch and by cluster.

```python
adata.obsm["X_scVI"] = model.get_latent_representation()

sc.pp.neighbors(adata, use_rep="X_scVI", n_neighbors=15)
sc.tl.umap(adata)
sc.tl.leiden(adata, resolution=1.0)

sc.pl.umap(adata, color=["batch", "leiden"], ncols=2)
```